Device-specific references form category C of Section 11 in protocols drafted with Anthropic's clinical trial protocol skill (`anthropics/life-sciences` on GitHub), and they are included only when the intervention is a device. The skill gives four templates, all FDA documents: the 510(k) Summary of the predicate device, cited by K number; the De Novo Classification Order for the device, cited by DEN number; the device classification with its product code; and the Class II Special Controls Guidance for the device type. Claude is asked for 5-10 such references.